**Worked example: a board update in Claude Cowork**

This walkthrough follows one document from request to review, using advice from Anthropic's Claude Cowork Product Guide and the guide's own illustrative prompt.

**The request.** "Draft a board update" is the guide's example of a less effective prompt. The effective version is:

"Draft a Q2 board update using the template at /Templates/Board Update Q1.docx as the structure. Pull metrics from the 'Q2 KPIs' sheet in my Finance folder, and use the narrative from my last three weekly updates in /Updates/2026 for tone and recent context. One page, no jargon."

Three inputs each have a role here: the template supplies structure, the sheet supplies metrics, and the weekly updates supply tone and recent context. The last sentence defines the deliverable.

**The revision.** Suppose the draft comes back about 80% right. The guide's advice is to iterate in place by telling Claude Cowork what to change. Claude Cowork remembers the conversation, and editing is faster for it than regenerating from scratch.

**The check.** A board update that draws on a metrics sheet contains numbers, one of the categories the guide singles out for review along with names, citations and financial implications. Claude Cowork speeds up the work without replacing the user's judgment, so the user reads the update before sending it.

**The next quarter.** If this update is a workflow the team repeats, the guide suggests considering a custom skill for it. Skills are pre-written playbooks for common deliverables and team workflows, and the guide says they materially improve output quality.